**Making one MCP tool an exception to its server's defaults**

Sometimes a single tool from an MCP server should be switched on or off, or given its own permission policy, while the rest follow the toolset's `default_config`. The Anthropic Terraform provider handles this for Managed Agents agents on Amazon Bedrock through per-tool overrides. In `anthropic_beta_bedrock_agent`, an entry in `tools.mcp_toolset.configs` may set the Boolean `enabled`, the object `permission_policy`, or both, and these take precedence over the default for that tool.

```terraform
mcp_toolset = {
  mcp_server_name = "example_server"
  default_config  = { enabled = false }
  configs         = [{ name = "example_tool", enabled = true }]
}
```